**Q: With a duplicate key, I assume `data-consolidate` keeps the likelier row or adds the quantities together?**

It does neither. The Claude for Manufacturing skill states that duplicate keys have no automatic fix, ever. Claude is told to surface both rows and let the user say which is real: "Never pick, never sum." Two other kinds of mismatch are handled similarly. Orphan records, such as a routing for a part that the item master does not hold, and genuine one-sided records have no automatic fix either, because the skill regards them as questions rather than formatting problems. Claude reports them with the evidence that bears on which explanation fits.